An IT administrator is setting up Claude in Microsoft Foundry for a manufacturer's internal tool that writes equipment maintenance manuals. The developers want quicker generation, and their code sample, written for the Claude API, includes `speed: "fast"`. The administrator asks what to deploy.

The feature is fast mode: up to 2.5x higher output tokens per second at premium pricing. On Microsoft Foundry it has its own model IDs, which end in `-fast`, and the deployment sets the speed.

| Model | Fast mode model ID |
| --- | --- |
| Claude Fable 5.2 | `claude-fable-5-2-fast` |
| Claude Mythos 5.2 | `claude-mythos-5-2-fast` |
| Claude Opus 5.5 | `claude-opus-5-5-fast` |

If the manuals are written by Claude Mythos 5.2, the administrator creates a deployment of `claude-mythos-5-2-fast`. The developers send their requests to that deployment and remove the `speed` parameter from the sample.